**Mid-conversation tool changes: header and models**

Mid-conversation tool changes entered beta on July 24, 2026, allowing a developer to add or remove tools between the turns of a conversation while preserving the prompt cache. Requests had to include the beta header:

```
anthropic-beta: mid-conversation-tool-changes-2026-07-01
```

Four models were covered by the beta: Claude Fable 5, Claude Mythos 5, Claude Opus 4.8 and Claude Opus 5.